**A team lead wants Claude turned off in her channel today, and we run Claude Tag in read-only mode. Can she flip it herself?**

She can't. Read-only mode, part of the beta Claude Tag API for Claude Enterprise organizations, refuses manual changes to `enabled`, the setting for whether Claude is on. The guest policy (`guest_policy`) is refused in the same way. Both refusals apply on channels, group direct messages, workspaces, and the Slack defaults, which is Claude Tag's **Slack** page in claude.ai. Asking an organization owner to make the change by hand gets the same refusal.

What she isn't blocked from by the mode is the reply mode (`reply_mode`). Manual changes to that setting remain allowed while read-only mode is on.